Deep into a long debugging session full of pasted screenshots, a mobile developer wants to retitle the session while Claude is still working, and she wonders how summarizing the conversation deals with all those pictures. Claude Code 2.1.70 touched both. Compaction, the step that summarizes a conversation, was improved to preserve images in the summarizer request. Keeping them there allows the prompt cache to be reused, which makes compaction faster and cheaper. The same release made `/rename` work while Claude is processing; before, the command was silently queued. It also reduced re-renders of the prompt input during turns by about 74%.